The `page` query parameter requests the next portion of a report in the legacy Usage and Cost API for Claude Console organizations. It works on both `/v1/organizations/usage_report/messages` and `/v1/organizations/cost_report`. Its value is the `next_page` string from the previous response, and a client sends it whenever that response has `has_more` set to `true`. Paging ends when `has_more` is `false`.

```bash
curl "https://api.anthropic.com/v1/organizations/usage_report/messages?\
starting_at=2025-01-01T00:00:00Z&\
ending_at=2025-01-31T00:00:00Z&\
limit=7&\
page=page_xyz..." \
  -H "anthropic-version: 2026-10-21" \
  -H "x-api-key: $ANTHROPIC_ADMIN_KEY"
```